**Q: Half of our customers signed up for Enterprise Frontier Safeguards and half didn't. Our provisioning script makes a Bedrock project for everyone. Is that wasted work?**

For the half without it, yes. Enterprise Frontier Safeguards (EFS) keeps retained prompts and responses in storage the customer controls, and on Amazon Bedrock each end customer who uses EFS is isolated in their own Bedrock project. End customers without EFS need no project. Their requests carry only their user profile ID, which identifies the end customer to Anthropic. With the Anthropic Python SDK:

```python
from anthropic import AnthropicBedrock

client = AnthropicBedrock(aws_region="us-east-1")

message = client.messages.create(
    model="us.anthropic.claude-fable-5-2",
    max_tokens=128,
    messages=[{"role": "user", "content": "Hello"}],
    user_profile_id="uprof_011CZkZCu8hGbp5mYRQgUmz9",
)
```

No project header is sent here. Serving a Claude Fable model or Claude Opus 5.6 to these customers also requires your account's retention mode to be `aws_review` in each Region you use.